If `npm test` is approved in Claude Code's auto mode without waiting for the classifier that reviews tool calls, a narrow allow rule such as `Bash(npm test)` explains it. By default, narrow Bash and PowerShell allow rules remain active and are resolved first, unless the command carries per-command allowed domains. A sweeping rule doesn't have this effect, because auto mode drops broad allow rules like `Bash(*)`.